The `case $(jq -r .type <<<"$event")` statement is the dispatcher in the interactive shell loop for Claude Managed Agents sessions (beta), written for Anthropic's `ant` CLI 2.14.1 or later with `jq`. Each `$event` is a JSON line from `ant beta:sessions:events stream`, transformed to carry `type` and `text` fields. The statement breaks out of the loop on `session.status_idle` or `session.status_terminated`, and it prints the text of each `agent.message`.

```sh
case $(jq -r .type <<<"$event") in
  session.status_idle|session.status_terminated) break ;;
  agent.message) jq -r '.text // empty' <<<"$event" ;;
esac
```